When someone joins Priya's climbing gym, she wants a series of welcome messages to follow on their own. The details trip her up: what starts the series, how long to wait between messages, whether returning members go through it again, and when a person should drop out.

Those questions line up with the `brevo-automation-workflows` skill, part of the Brevo Skills – Automations.app plugin in the Claude marketplace. According to the listing, the skill plans Brevo automations with verified triggers, delays, splits, re-entry, exit rules and a suitable messaging channel. In Priya's case the trigger is what starts the series, delays set the waits, splits send members down different paths, re-entry covers returning members, and exit rules decide who leaves. The listing describes the skill's job as planning. Priya can get it by choosing "Add to Claude" on the plugin's page.